**Five mistaken beliefs about Claude's bash tool**

*"The bash tool always needs a beta header."* The `anthropic-beta: computer-use-2024-10-22` header goes with `bash_20241022`, a version limited to the retired October 2024 Claude Sonnet 3.5 model and available in the SDK's beta namespace only. The current `bash_20250124` needs no beta header.

*"Reading until end-of-file collects a command's output."* Commands run inside one long-lived bash process, and a pipe to a live process never signals end-of-file. In Python, build a unique marker with `f"__CLAUDE_BASH_DONE_{uuid.uuid4().hex}__"`, write `f"{command}\necho {sentinel}\n"` to stdin with that marker as `sentinel`, flush, and read stdout lines until the marker shows up.

*"Every call contains a command."* For a response block whose `type` is `"tool_use"` and whose `name` is `"bash"`, check `content.input.get("restart")` first. When it is set, kill the shell, wait for it, start a new one and answer with a confirmation like "Bash session restarted". Otherwise run `content.input.get("command")` and return its output.

*"Splitting with `shlex.split` exposes every operator."* Take a Python validator that refuses unparseable or empty input, allows only `ls`, `cat`, `echo`, `pwd`, `grep`, `find`, `wc`, `head` or `tail` as the first token, and refuses later tokens that equal `&&`, `||`, `|`, `;`, `&`, `>`, `<` or `>>` or begin with `$` or a backtick. It accepts `cat data.txt|grep x`, since `data.txt|grep` survives as a single token. Such a check is no enforcement boundary; isolation in a container or virtual machine is the real control.

*"That validator suits any workload as written."* It rejects spaced `&&` chains, pipes and redirection, all of which common bash tool examples rely on, such as writing a file with `cat > fetch_joke.py`. The set of permitted commands and operators is a decision for each application.